A language school runs two tools: a TypeScript quiz builder that uses `@anthropic-ai/vertex-sdk`, and a C# lesson planner that uses `Anthropic.Foundry`. A developer updating the team wiki's dependency table assumes that these add-on packages change license whenever the main Claude SDK does.

Each of these packages actually changes from MIT to the Apache License, Version 2.0 in its own 1.0.0 release, so the version to check is that of the package itself.

- TypeScript: `@anthropic-ai/bedrock-sdk`, `@anthropic-ai/vertex-sdk`, `@anthropic-ai/foundry-sdk`, `@anthropic-ai/aws-sdk`, and `@anthropic-ai/google-cloud-sdk`.
- C#: `Anthropic.Bedrock`, `Anthropic.Vertex`, `Anthropic.Foundry`, `Anthropic.Aws`, `Anthropic.GoogleCloud`, and `Anthropic.Mcp`.

In practice they move together with the main SDK releases for API version `2026-10-21`. Version 1 of the TypeScript packages needs v1 of `@anthropic-ai/sdk`, and 1.0.0 of the C# packages needs `Anthropic` 13.0.0, so both belong in the same upgrade. After it, the wiki rows for `@anthropic-ai/vertex-sdk` and `Anthropic.Foundry` read Apache 2.0.